**Before letting a box-office agent refund tickets mid-chat**

A concert venue's agent on Claude Managed Agents issues refunds through a custom tool. The product lead wants it to keep answering staff while slow refund batches process, and assumes that one setting is the entire job.

The setting is `async_tools` with the value `{"type": "enabled"}` at session creation, which turns on async tools (beta, select models, header `managed-agents-2026-04-01`). Two other things come with it.

First, the client has to answer each tool call that waits on it when that call's event arrives. A call waits on the client while it needs a confirmation or a result from the application. The venue's existing client might need an update to do this.

Second, read the guidance on using async tools safely before building. It matters most when a tool takes a risky step, such as a deploy or a payment, and refunds move money.